Years ago, a build engineer replaced git on the team's servers with a home-made script that passes along only the options on its approved list and rejects the rest. After a Claude Code update, sessions on those servers fail and plugins won't install.

The script is the first suspect. Claude Code 2.1.345 (December 10, 2026) made a breaking change on the self-hosted runner to what Claude Code passes to git. If a custom `git` script stands in git's place and blocks what it doesn't know, sessions and plugin installs can fail. The engineer should see what the script is now refusing and let it through, or take the script out of git's place on the runner. The warning is aimed at stand-in scripts that block unfamiliar input.